**Finding Claude Science output on a remote machine**

Output from Claude Science on a machine connected with remote control lands in two places. Reports and exports always stay in `~/claude-science`, along with copies of finished files when the machine runs Linux. Results go wherever you pointed during setup, which can be any new folder outside your data folders. If you simply pressed Enter at that prompt, look in `~/claude-science-work`.